`inferenceGatewayAuthScheme: "x-api-key"` took on a side effect in Claude Desktop v2.9939.2 (2026-09-24). In third-party (3P) deployments, Code and Cowork sessions on a gateway configured this way stopped sending nonessential Claude Code traffic to `api.anthropic.com`. That traffic covers usage telemetry, error reports, and release-note and registry fetches. The result is the same as when `disableNonessentialTelemetry` is `true`.